**Icons in the `pptx` skill**

`react-icons` is the icon source in the `pptx` skill of Anthropic's anthropics/skills repository. An icon is rendered to SVG with `ReactDOMServer.renderToStaticMarkup`, rasterized with `sharp` at 256px or more, and inserted into the slide with the `pptxgenjs` method `addImage`. The `image/png;base64,` prefix on the data string is required. In the call below, `buf` holds the rasterized image.

```js
addImage({ data: "image/png;base64," + buf.toString("base64") })
```